**Q: Okay, I switched on Dictate anywhere in Claude Desktop. I use a Mac at home and Windows at the office, so what do I actually press to start talking?**

The key depends on the operating system. On your Mac, hold Right Command. On the Windows machine, hold Right Ctrl, which is also the key on Linux. While holding it, say what you want to write the way you would normally talk. Dictate anywhere is the setting that enables quick write, the Claude Desktop dictation feature that the Claude changelog announced in beta on December 17, 2026, and quick write types your words where your cursor is in the other app. Both shortcuts use the right-hand key specifically.